Claude Tag can run tasks that take days. A user hands @Claude a complex task in Slack, and Claude works on it while the user moves on to other projects. According to Anthropic, Claude follows up, asks for input or comes back when the task is done.